**If one of our customers abuses our Cyber Defender Program product, could Anthropic cut off model access for all the others too?**

It could, if your requests don't identify customers. The Anthropic Cyber Defender Program Requirements (version 1.0, effective November 16, 2026) require a Constrained Offering to attach a unique identifier for the relevant Approved End Customer to each Program Model request.

When identifiers aren't configured per Approved End Customer, Anthropic may need to suspend Program Model access for the entire Program Offering to address suspected misuse, instead of suspending it for the individual customer. As a program participant you acknowledge that possibility. Give every Approved End Customer its own identifier and attach it to every request made for that customer.